**Removing the advisor tool from `tools`**

The advisor tool, the beta Claude API tool for consulting a second model, can be left out of `tools` on a later turn even though `messages` still holds `advisor_tool_result` blocks. Those blocks raise no error provided that the `advisor-tool-2026-03-01` beta header is still sent. On that turn the model cannot call the advisor. A 400 remains possible for two other reasons: an advisor call is still pending, or the edit to `tools` invalidates earlier thinking blocks where the history-editing check is enforced.